# Comparison: Financial Data and Industry Research in the Speeda Connector

The Speeda connector, listed in Claude's marketplace, offers both company figures and written analysis. Its listing says that it gives access to standardized company financials, analyst-written industry and trend reports, expert insights, and primary disclosures such as securities reports and timely disclosures. The same listing says that new data and features are added on a continuous basis. Two groups of six tools show the contrast between figures and analysis.

| Financial data tools | Industry research, report and insight tools |
|---|---|
| `get_as_reported_financial_statements` | `get_industry` |
| `get_company_financial_indicators` | `get_industry_report` |
| `get_company_financial_reports` | `get_industry_segments` |
| `get_business_segments` | `fetch_insights` |
| `get_daily_quotes` | `fetch_single_insight` |
| `get_element_value` | `fetch_single_report` |

**Subject.** The names on the left deal with statements, indicators, financial reports, business segments, daily quotes and element values. Those on the right deal with industries, reports and insights.

**Prefix.** Every financial tool starts with `get_`. The research group is split evenly, with three `get_industry` names and three names that start with `fetch_`.

**Similar names.** The word "segments" appears on both sides, in `get_business_segments` among the financial tools and in `get_industry_segments` among the industry tools. "Report" also crosses the line: `get_company_financial_reports` belongs with financial data, while `get_industry_report` and `fetch_single_report` belong with research.